A weekly report agent that should be limited to $20 per run needs the amount written as `"2000"`, a string of cents in which `"500"` would be $5, with `USD` as the only permitted currency. In Claude Managed Agents (beta), every session the cron schedule creates receives a copy of that cap at fire time and then behaves exactly as a directly budgeted session does. The setting is the deployment's `budget`, the same object that sessions use:

```json
"budget": {"type": "limit", "max_list_cost": {"amount": "2000", "currency": "USD"}}
```